**Which text makes a tool findable?**

In the definition below, the name `get_weather`, the description, and the argument names `location` and `unit` can all produce a match. Descriptions written for arguments are searchable too.

```json
{
  "name": "get_weather",
  "description": "Get current weather for a location",
  "input_schema": {
    "type": "object",
    "properties": {
      "location": { "type": "string" },
      "unit": { "type": "string", "enum": ["celsius", "fahrenheit"] }
    },
    "required": ["location"]
  },
  "defer_loading": true
}
```

The feature doing the matching is the Claude API's tool search tool on Claude 4.5 and later models, and the coverage is identical in its regex and BM25 variants.